**Why did fetching a file by ID return metadata?**

A request to `GET /v1/files/{file_id}` in the Claude Files API gives back metadata about the file. A developer who wanted the file's actual content should call `GET /v1/files/{file_id}/content` instead, the operation named DownloadFile. The metadata request has its own name, GetFile, and in the SDK it appears as the method `retrieve_metadata`. Neither call needs a beta header, because the Files API is no longer in beta.